A business owner whose preferred tool is unlisted or unconnected can still bring it into tax preparation with Anthropic's small-business plugin. The connector directory is searched first, Zapier is the route when the directory has no match, and hand-building against a raw API is ruled out. The newly connected tool is then treated as an optional connector, subject to the same approval gates as the rest. The `tax-prep` skill tells Claude to offer this path through `build-connector`, because its listed connectors are tested routes and not a limit.